A solo developer is building a research helper for podcast producers. He has no operations staff and no wish to look after a server for the agent. Nor does he want to write the code that cycles between asking the model, running a tool and asking again.

Claude Managed Agents is the path for him, since it offloads the most implementation of the three paths for building with Claude. Anthropic hosts three things on the developer's behalf: the agent loop (that cycle of model calls and actions), tool execution, and the runtime. The other two paths leave more with him. Using the Claude Agent SDK, he would get the loop and tool execution but would operate the process himself. Choosing the Messages API would mean writing the loop and running his own tools and infrastructure, in exchange for the most control.